At the last retrospective, Owen's team argued over how bad the on-call week had been. One person remembered three pages and another remembered eight, and nobody could say why a migration ticket had carried over.

Claude Cowork can draw those answers from the team's tools, with a connector for each. For a sprint retro and on-call handoff, three connectors play distinct parts:

- **Linear** reads the closed cycle: what was planned, what shipped, what carried over and why.
- **Slack** pulls the team and on-call channels for context the tickets don't capture, such as why something slipped or the 2am page.
- **PagerDuty**, which is optional, lists every page in the rotation so toil is counted, not estimated.

Owen connects Linear and Slack for the story behind the migration ticket, and adds PagerDuty to settle the page count.